**Q: Did Brex's compliance drop below the industry norm once it automated most transactions?**

No, Anthropic reported the reverse. Its November 3, 2025 article "Building AI agents for startups" said Brex hit 94% compliance rates compared with a 70% industry standard, while automating 75% of transactions. The article also credited Brex with saving its customers $56.5M annually. Anthropic used Brex, together with StackBlitz, to support its claim that AI agents break the usual tradeoff between speed and quality, in which shipping too fast hurts quality and chasing perfection lets competitors pull ahead.